General guidance on formatting a pitch deck in PowerPoint, from layout and text to tables and charts, has its own reference document within Anthropic's Pitch Agent plugin. The advice is offered as best practice, meant to be fitted to whichever template a given deck uses. That document is `formatting-standards.md`, which ships with the plugin's pitch-deck skill in the anthropics/financial-services repository on GitHub.